**Our company is on Claude Enterprise with consumption pricing, and I'm the only admin. I keep hearing that getting spend under control means a long rollout with a whole team involved. Does Anthropic's cost controls webinar assume that?**

It assumes the opposite. Anthropic's on-demand webinar "Scaling Claude with Cost Controls" sets out to make consumption-pricing spend on Claude Enterprise predictable with a lightweight setup that one admin can turn on the same day. That setup has four parts: model defaults, per-teammate spend visibility, natural language cost answers from Analytics Chat, and usage and cost reporting through the Analytics API. The 45-minute session demos important settings as it goes and also addresses how to think about deploying Claude across an organization.